**What bounds each kind of vault secret?**

*New here. A vault seems to hold two sorts of credentials. What keeps each from being used in the wrong place?*

Vault secrets in Claude Managed Agents (beta) are kept outside the sandbox, and the limits depend on the type.

An environment variable credential appears to sandbox code as a placeholder. Three things limit it: the hosts the credential allows, its injection location, and the environment's allowed hosts.

An MCP credential never enters the sandbox at all. Its limit is the MCP server URL it is for.

Neither arrangement shrinks what the key itself may do, so restrict its permissions at the service that issued it.